**Several of us publish updates to the same organization plugin. Does the API say who uploaded a given version?**

Yes, through `created_by` on the PluginVersion object, which is the object that the Claude API's Create Plugin Version endpoint returns. The Plugins API is available to Claude Enterprise organizations only. The field identifies who uploaded the version, as in this sample response excerpt:

```json
"created_by": {
  "email_address": "user@example.com",
  "type": "user_actor",
  "user_id": "user_01WxYzAbCdEfGhJkMnPqRsTu"
}
```

Here the uploader has the type `user_actor`, an `email_address`, and a `user_id` that begins with the prefix `user_`. The value of `created_by` is null when the uploader was not recorded, so any report built on it should allow for versions with no uploader information.